**The Anthropic API is stateless**

The Anthropic API is stateless, meaning that neither the API nor Claude stores conversation history or messages from one request to the next. Every request is completely independent of the ones before it. When Claude answers a request, it has no memory of previous exchanges, so a question an application sent a moment earlier is unavailable unless the application includes that question again in the new request.